`client.Beta.Skills.Delete()` is the Anthropic Go SDK's beta method for deleting a Skill. Version 1.68.0 (2026-08-27) changed it to delete the Skill together with all of its versions. Before that release, the method refused the deletion while any version of the Skill existed. Its return type was renamed as well:

```
client.Beta.Skills.Delete()
  before 1.68.0: BetaSkillDeleteResponse
  1.68.0:        BetaDeletedSkill
```